Before letting Claude work in a booking site for him, a tour guide named Tomás has two questions. The site asks for a password and a one-time code, so he wants to know whether Claude will see either of them. He also wants to know how long Claude can keep using the login afterward.

Anthropic's July 16, 2026 announcement of the beta 1Password integration for Claude covers both points. It is 1Password that fills the login or the one-time code, and the filling happens outside Claude's view, which is how Claude can sign in without seeing the password. On duration, access ends when the task does. Once Tomás approves the request with biometrics, the access lasts for that browser task and stops when the task is over.